Data from the same day can expire at different times, because the Compliance API applies six retention horizons. A record in the Activity Feed stays for 6 years, while chats, files and projects remain only as long as the claude.ai retention policy allows and can go earlier if a user deletes them. Transcripts from users' machines (local sessions) get 6 years, unless a finite custom period replaces that default, and get 30 days under HIPAA readiness. Neither remote (cloud) session transcripts nor Claude Tag transcripts come with a default period. Nothing is kept of content that was hard-deleted through the API.